Ngozi operates her company's Claude apps gateway on Amazon Bedrock. Her identity provider leaves the id_token out of refresh responses unless it is asked for the `openid` scope again. She is also reviewing which AWS permissions the gateway needs.

Claude Code 2.1.260 has an entry for each concern. It added `oidc.scope_on_refresh` to the gateway, intended for identity providers (IdPs) that return an id_token on refresh only when asked for `openid` again.

On Amazon Bedrock, the release changed how the gateway counts input tokens for an aborted request. It used to send a one-token request. As of 2.1.260 it uses AWS's free CountTokens API instead. For that, Ngozi needs to grant this permission:

```
bedrock:CountTokens
```